**Q: I've built plenty of daily pipelines, and reruns usually leave duplicates. How does the claude-for-manufacturing pulse pick between two records for the same site and day?**

It doesn't pick. The plugin's pulse day record contract says a second record with the same `record_key` cannot happen, because the write is a `set` by key. The key has the form `<site>_<YYYY-MM-DD>` and is the `ArtifactData` document key in `pulse_days`:

```yaml
record_key: Fairview_2026-08-31
```

A re-run of `morning-plant-pulse` for the same day overwrites the existing record instead of adding another. The contract still gives a rule for the case it considers impossible: if a reader ever sees two records with the same key, it reports both and uses neither.